**Q: My guess is that Claude Code at Stripe mostly caught on with people who live in the terminal and didn't want to change editors. Am I close?**

You have it right. Anthropic's customer case study on Stripe says Claude Code found its niche among developers who wanted a capable assistant that fit into their existing command-line workflows without requiring them to switch editors. Claude Code was one of six AI coding assistants that Stripe's developer infrastructure team had enabled, because the team saw that engineers differ in how they like to work. Infrastructure engineers prefer command-line tools, and product engineers want in-editor experiences. Claude Code served the developers who preferred the command line.